# How to replace the CA behind your own MCP tunnel server certificate

A Claude Enterprise MCP tunnel depends on a certificate authority (CA), and requests fail once that CA expires. If you supplied a server certificate when you deployed the tunnel, use the procedure called "Replace the CA of your server certificate". On Helm, such an install uses the `serverCertSecret` value, and every `kubectl apply` or Kustomize install also belongs here and follows the Helm steps. Complete the preparation for the replacement first: it includes a terminal with OpenSSL 3, access to each install, an Owner, and room for one more CA under the tunnel's limit of two.

Work through the seven steps in this order:

1. Record the old CA's fingerprint.
2. Create the new CA.
3. Add the new CA to the tunnel.
4. Deploy a certificate from the new CA.
5. Stop serving the old certificate.
6. Test the tunnel.
7. Revoke the old CA.

For step 1, find the `ca.crt` of the CA that signed the `tls.crt` you have deployed. Change to the directory that holds it, print the SHA-256 fingerprint, and record the output:

```bash
openssl x509 -in ca.crt -noout -fingerprint -sha256 | cut -d= -f2 | tr -d : | tr A-F a-f
```

The recorded value identifies which CA an Owner revokes in step 7.

Step 2 happens in your own certificate system. Create a self-signed root CA that satisfies all of the tunnel's CA certificate requirements and that is dedicated to the tunnel. Save its certificate as `ca.crt` in a new directory.